Streaming is advised once a Claude Opus 5.6 request allows 64,000 or 128,000 tokens, and those are the figures to start from: the larger one for agentic coding, the smaller one for other work at `xhigh` or `max` effort. They are high because the model's thinking is counted against the limit, and a long turn can be cut short if the number is low. The Messages API parameter that holds the value is `max_tokens`, spelled `MaxTokens` in C# and Go and `maxTokens` in Java and PHP.